Under `tools` in its `agent.md`, the Field monitor agent for Claude Managed Agents combines two toolsets. The first entry consists only of the type `agent_toolset_20260401`. The second has the type `mcp_toolset` and adds `mcp_server_name: notion`, tying it to the Notion MCP server that the same frontmatter declares in `mcp_servers`.

```yaml
tools:
  - type: agent_toolset_20260401
  - type: mcp_toolset
    mcp_server_name: notion
```